`agent.version` is the Python attribute you pass when pinning a Claude Managed Agents (beta) session to one version of an agent. The server persists every agent and versions it, adding a new version each time an update changes the agent. Pinning sessions to a specific version lets you promote a newer one or roll back to an older one without a deploy.

```python
session = client.beta.sessions.create(
    agent={"type": "agent", "id": agent.id, "version": agent.version},
    environment_id=environment.id,
)
```